**Design Note: Knowing What n × R Really Is**

Before the `/claude-api hillclimb` workflow begins tuning a Claude-powered app against a fixed eval, it estimates the eval's noise floor. That figure is the paired-difference confidence-interval half-width on the chosen target metric at the current n × R, meaning n cases times R reps. It is taken from the baseline at its actual rep count. This note covers keeping the counts honest and responding to a bad result.

**Cases that should not be scored.** A zero in the baseline has two possible origins. The harness may have failed, or the grader may have issued a verdict. The runner's failure record distinguishes them, whether that record is a per-case error field or an errors sidecar. All zero-scoring cases are classified, and those caused by harness errors are excluded from the scored denominator before round 1.

**Requests that should be visible.** Request retries must back off with jitter, a randomized delay, and must be counted instead of absorbed. The served `model` must also be confirmed. `runner-scaffold.mjs` asserts both by default, while a user-supplied runner has to be checked for each.

**When the noise floor is too large.** If the noise floor is bigger than the headroom (ceiling minus baseline) or the smallest improvement worth acting on, the target gain cannot show. Three remedies are offered: raise R with more reps, raise n with more cases, or adopt a finer-grained metric. Since the noise floor comes from the baseline, the problem can be raised before the loop starts and need not surface after five rounds.